Inside a real-estate listing assistant sits a file of hand-written interfaces named `ChatTurn`, `ModelReply` and `ToolSpec`. They describe what is sent to and received from Claude, and the team maintains them alongside the rest of the app.

Those interfaces duplicate what the Claude API TypeScript SDK, `@anthropic-ai/sdk`, already exports. Code should use the SDK's own types for all API data structures instead of redefining equivalents. `Anthropic.MessageParam` types an entry in the conversation history, `Anthropic.Message` types a response, and `Anthropic.Tool` types a tool definition.

```typescript
import Anthropic from "@anthropic-ai/sdk";

const client = new Anthropic();

const messages: Anthropic.MessageParam[] = [
  { role: "user", content: "Draft a listing for a two-bedroom flat." },
];

const response: Anthropic.Message = await client.messages.create({
  model: "claude-opus-5-6",
  max_tokens: 16000,
  messages,
});
```

Once the three home-made names are swapped for these types, the interface file can be deleted.